The Miro connector is a component of the Miro plugin for Claude Code. It links Claude to a user's Miro boards through the Miro MCP server, using OAuth. The plugin includes the connector in addition to its six custom skills, such as `/miro-browse` for summarizing boards and `/miro-diagram` for creating and updating diagrams.